A small object appears under `verify/` in a bucket and vanishes again. The developer of a plant-care advice app, who has an alert on every write, suspects a bug in his own code.

This is expected activity for an Amazon S3 bucket connected to Enterprise Frontier Safeguards (EFS) on Claude Platform. **Test setup**, the check pressed in the Claude Console after deployment, and the checks that run later do three things. They read the bucket's configuration. They try the IAM roles that Anthropic assumes, and some of those tries are meant to be refused. They also write, read and delete one small test object under `verify/` or `safeguards-data/verify/`.

The check for transcripts uses its own location: it writes and deletes one object under `transcripts/test-setup/`. He can treat short-lived objects at those three paths, and some refused role attempts, as part of these checks.